Three patch updates into a maintenance sprint, the engineer behind a weather briefing bot for sailors wonders whether each update has also shifted the bot onto a newer edition of the Claude API. The bot is written in Go and uses the Anthropic Go SDK.

The updates did not shift it, as long as they stayed inside one major version. Each Claude API request runs under an API version, and the Go SDK links that choice to its major version number. Requests go out under whichever API version was current at the time that major version was released. Version 2.0.0, for instance, was the first to use `2026-10-21`. To work out the bot's API version, the engineer looks at the SDK major version it depends on; for v2, the module path is `github.com/anthropics/anthropic-sdk-go/v2`.